Losing the cache is the price of forcing a clean restart of an nf-core Nextflow run, which is done with `rm -rf work/ .nextflow*` followed by `nextflow run nf-core/<pipeline> ...`. The non-destructive check, `ls -la work/`, simply confirms that the work directory is present. Both are offered for runs that will not resume in the nextflow-development skill's troubleshooting reference, distributed with the bio-research plugin from Anthropic.